Having trends analyzed, opportunities found and a next move prepared before logging in is the benefit that one Claude marketplace listing claims for its product. The listing belongs to Orion by Gravity, presented as an autonomous AI analyst. In its own words, Orion "works 24/7, analyzing trends, uncovering opportunities, and teeing up your next move before you even log in."